**Q: A colleague told me that the Jetpost plugin's tools go beyond plain notes and include things called applets and components. True?**

Your colleague is right. Seven tools on Jetpost's listing in the Claude marketplace name applets, components or a UI spec:

```
add_applet
edit_applet
get_applet
add_components
get_note_components
move_component
get_ui_spec
```

Three of the names refer to applets (`add_applet`, `edit_applet` and `get_applet`), three refer to components (`add_components`, `get_note_components` and `move_component`), and `get_ui_spec` refers to a UI spec. They appear by name in the same alphabetical tool list as the plugin's note and workspace tools, such as `create_note` and `create_workspace`.